**Finding your scheduled tasks in Claude**

*I'm new to this. I set up a morning briefing by describing it to Claude, and now I can't work out where it went. Where do I manage it?*

Look for **Scheduled** in the left sidebar or under **Explore**, and select it. You can also go straight to claude.ai/scheduled-task, which helps if you don't see the entry in either place. That page is where Claude scheduled tasks are managed: you can view them, review their runs, edit them, pause or resume them, run one on demand, and delete them. Scheduled tasks are available on all paid plans (Pro, Max, Ultra, Team, and Enterprise).